Letting security teams work where they already do was the purpose Anthropic stated for bringing one of its models into the cyber defense tools of its partners. The model in question was Claude Mythos 5. When Anthropic said this on August 21, 2026, it called the partner availability coming soon, so it had been announced but had not yet arrived.